Priya has written a small MCP server for her team's recipe database, and she has been testing it by pasting JSON-RPC messages into a terminal and squinting at the replies. She wants something she can click through in a browser instead.

The MCP Inspector web client fits. It is the graphical and richest surface of the Inspector. It runs as a single-page app in the browser, and a small Node server behind it owns the actual MCP connections. Priya does not need a mode flag to get it, because the web client is the default mode:

```bash
npx @modelcontextprotocol/inspector
```

The launcher prints a URL that contains a session token. Priya opens that printed URL and adds her server in the UI.